ARIA (Adaptive Runtime Intelligence) is a factory-maintenance project built by Idriss Benguezzou and Adam Hnaien for Anthropic's Built with Opus 4.7 hackathon, where it won the Best Use of Claude Managed Agents prize. The system continuously watches factory machines and generates custom diagnostics and repair plans when trouble appears. In the ARIA build, Claude Managed Agents handled the agent infrastructure, while the two builders made the domain logic and design decisions by hand.